**Surely the SDK strips credentials out of URLs before Claude sees my driver's tab list?**

It doesn't. The beta browser toolset in Anthropic's Python and TypeScript SDKs never parses tab URLs, download URLs, or the URL your `navigate` member returns. Claude reads them as your driver wrote them, apart from three cleanups: line breaks and other control characters become spaces, the ends are trimmed, and each URL is cut at 4,096 characters.

As a result, a username or password embedded in a URL reaches Claude. The contents of a `data:` URL and the path in a `file:` URL do too.